**Where are `ttlMs` and `cacheScope` defined in the MCP schema?**

*Which type holds the caching fields? TypeScript, please.*

They belong to `CacheableResult`, a new interface introduced by SEP-2549, the Model Context Protocol (MCP) proposal created 2026-04-09 and now Final. It is a standalone type that extends `Result` and owns both caching fields. With comments removed, the TypeScript schema change is:

```typescript
export interface CacheableResult extends Result {
  ttlMs: number & { readonly minimum: 0 };
  cacheScope: "public" | "private";
}
```

`ttlMs` is the time-to-live in milliseconds and cannot go below 0, while `cacheScope` accepts one of two strings. This is the shape as accepted in the SEP; the current MCP specification is authoritative if it has changed since.